Anthropic's test impact analysis service, also called its test selection service, is a deterministic system that decides which tests run on each code change based on past performance and package relevance. As Sachin Malhotra described it in September 2026, it depends on two deterministic components staying in sync. The "listener" records the test results from every continuous integration (CI) run. The "selector" reads the test result history and determines which tests run on which opened pull requests (PRs).